The user, not the calendar search, settles which meeting a set of minutes covers. Any matching events are listed and the user picks one or says the meeting is a different one. Where the calendar connector lacks authorization or comes back empty, three direct questions replace the list: what meeting, what date, and what type (full board or which committee). Claude works this way under the board-minutes skill in Anthropic's corporate-legal plugin.